At a 3D printing service, the operations screen marks a slicing job "finished by our worker" as soon as a result for it appears on the event stream. One afternoon a job gets that label while the worker is still grinding away, just after someone interrupted the session.

The service uses Claude Managed Agents (beta, header `managed-agents-2026-04-01`) with async tools, where the agent makes tool calls from short scripts that it writes. In these sessions the client isn't the only author of `user.custom_tool_result` events. The server writes this event when it closes a call, such as at an interrupt, and a script can send it as well. The screen therefore can't take the event as proof that the worker answered. A closed call matters in practice: the server ignores the client's result, but the client's code keeps running, so the client should watch for the server's error result.